Turning on a beta for Claude on Amazon Bedrock's `bedrock-runtime` endpoint takes two things: the beta's name in the request body, since InvokeModel reads it there, and the parameter that the beta defines. Python developers don't place the name by hand. The Anthropic SDK, installed with `pip install -U "anthropic[bedrock]<2"`, does so when you pass `betas=["<beta-name>"]` to `client.beta.messages.create` on an `AnthropicBedrock` client. Compaction serves as the example:

```python
from anthropic import AnthropicBedrock

client = AnthropicBedrock(aws_region="us-west-2")

response = client.beta.messages.create(
    model="global.anthropic.claude-opus-4-6-v1",
    max_tokens=16000,
    betas=["compact-2026-09-04"],  # beta name, sent in the body
    messages=[
        {"role": "user", "content": "Name the main entities for a recipe app."},
        {"role": "assistant", "content": "Recipe, Ingredient, and Step."},
        {"role": "user", "content": "Now suggest field names for Recipe."},
    ],
    compaction={"type": "summarize"},  # the beta's parameter
)
```